Archive Agent and List Agent Versions are two operations in the beta Bedrock API of the Claude Platform that extend a single agent's path. Archive Agent is a `POST` request with the suffix `/archive`. List Agent Versions is a `GET` request with the suffix `/versions`. In both paths, `{agent_id}` stands for the identifier of the agent concerned.

```
POST /anthropic/v1/agents/{agent_id}/archive
GET  /anthropic/v1/agents/{agent_id}/versions
```